Git synchronization is how plugins in a Git-synchronized marketplace get new versions. The change is made to the files in the repository, and the next synchronization stores them as a new version. A person who manages the marketplace can start a synchronization from claude.ai. The Claude Plugins API has no way to start one, so a script using that API cannot trigger the update itself.